Spend caps and included plan credits on Claude Platform follow two separate clocks. An organization's monthly spend cap, toward which credit-paid Claude API usage counts, resets on the first of each calendar month. The API credits that come with a Claude Max, Ultra, or Team plan refresh on the plan's billing cycle instead, or monthly when the plan is annual. The two dates therefore don't have to match.